**Q: How do I tell who kicked off a Smart Report, and whether they did it as an admin? Some of my rows have nothing in those columns.**

Read two optional fields on the `claude_insights_report_triggered` activity, which Claude's Compliance API returns from `GET /v1/compliance/activities` when a Smart Report (an aggregate analysis of organization usage) is started. `requester_account_id` names the member who triggered the report, in the form "user_01HX...". `admission_arm` tells you how that member was admitted: `"admin"` for an organization admin, `"delegate"` for a member allowed to run reports on a limited scope, or `"unspecified"`.

Older rows can be blank because neither field is set on events recorded before the field existed, so handle missing or null values for both.